**Here's my worry: I talk through my Function results with Claude today, and next week my numbers pop up in some unrelated chat because of memory. Will that happen?**

Claude's memory feature is designed to prevent that. For people using the Function integration (the Function Health connector), Anthropic built memory so that Claude does not use sensitive health data in future conversations. It does still keep your areas of concern in mind to inform your conversations. The design therefore separates two things: the sensitive health data itself, which Claude doesn't use later, and your areas of concern, which can still shape later conversations. The Function Health connector is available to Function members on Claude Pro, Max, or Ultra in the United States.